A songwriter hums and talks through a verse idea into the Claude app on his iPhone, then goes looking the next day for the audio so he can hear how he phrased it. He finds his words in the chat, but no recording. That is how dictation in Claude for iOS and Android works by default: once the speech has been converted to text, Anthropic deletes the audio recording. What remains is the prompt, saved as text in his chat history, where he can reread it alongside Claude's written reply. Users on Free, Pro, Max, and Ultra plans can choose to share their dictation recordings with Anthropic to help improve dictation and voice mode, but deletion after conversion is the default.